Transcripts of sessions in Claude Managed Agents, a beta feature, stay stored until you delete them, since each session is a stateful resource. The product is listed as not eligible for zero data retention, abbreviated ZDR. The only case carved out of that rule is self-hosted Managed Agents running under Legacy ZDR.